**Handoff note: the issue agent moves from Java code to Terraform**

I am passing you an agent built on Claude Managed Agents that uses the MCP connector (beta) to reach a Model Context Protocol (MCP) server named `github`. It was created from a Java service, and you will now define it as an `anthropic_beta_agent` resource.

*Field names change.* The Java SDK, like PHP, spells the toolset settings `defaultConfig` and `permissionPolicy`. Our C# and Go colleagues see `DefaultConfig`, `PermissionPolicy`, `Configs`, `Enabled`, `Name`, `Type` and `Tools`, so their notes say `DefaultConfig.Enabled` where the JSON says `default_config.enabled`. In Terraform, write `default_config`, `configs` and `mcp_server_name`.

*The toolset.* The agent has one tool disabled. Put this in the resource's `tools` argument:

```hcl
tools = [{ mcp_toolset = { mcp_server_name = "github", configs = [{ name = "delete_repository", enabled = false }] } }]
```

If you later prefer to name the permitted tools, add `default_config = { enabled = false }` and list each one with `enabled = true`.

*Keep the pair intact.* The toolset's `mcp_server_name` has to match the `name` of a server that the agent declares. If you drop the toolset and keep the server, or the reverse, the API rejects the definition.

*Changing the model.* The agent runs on claude-opus-5-6. The connector also supports claude-opus-5-5, claude-opus-5, claude-opus-4-8, claude-opus-4-7, claude-opus-4-6 and claude-opus-4-5-20251101. Outside Opus, the choices are claude-sonnet-5-6, claude-sonnet-5-5, claude-sonnet-5 and claude-sonnet-4-6; claude-haiku-5-5 and claude-haiku-4-5-20251001; claude-fable-5-2, claude-fable-5-1 and claude-fable-5; and claude-mythos-5-2, claude-mythos-5-1, claude-mythos-5 and claude-mythos-preview.